Prompt hillclimbing is Step 3 of an eval-driven cost-reduction search for a Claude-powered app. It means editing the prompt in rounds and scoring each version on the app's eval. The step begins only once the model is frozen, that is, after the earlier walk over models and effort levels has settled which model the app will use. A climb carried out before that choice is wasted, since gains found for one model do not carry over to another.